Wei, a junior developer at a recipe site, sends raw user posts to the Claude API expecting sentiment numbers. The model replies with friendly small talk, and his scoring function never runs.

His request uses `tool_choice={"type": "auto"}`, where Claude decides whether to call a tool, and it has no well-written prompt. Under those conditions Claude may skip the intended tool entirely. In the Claude Cookbook "Tool choice" notebook (published May 15, 2024), `claude-haiku-5-5` received the tweet "Holy cow, I just made the most incredible meal!" and answered conversationally, asking what the person had made, without calling `print_sentiment_scores`.

On Claude Haiku 5.5, Wei can force the call:

```python
tool_choice={"type": "tool", "name": "print_sentiment_scores"}
```

Claude Opus 5.5, Claude Sonnet 5.5 and Claude Fable 5.1 reject forced `tool_choice` with a 400. One option on those models is to keep `auto` and add an explicit instruction naming the tool.